Where does the code that handles each shared-screen image go? Kwame, who writes desktop software for an architecture firm's Zoom design reviews, has that question before he writes anything else.

It goes in a renderer delegate, the class whose callbacks the Zoom Meeting SDK for Windows invokes. Implementing it is Step 1 of the Windows screen share capture example in the partner-built Zoom plugin (Anthropic's knowledge-work-plugins repository). The example names the class `ZoomSDKShareRendererDelegate`, derives it from `ZOOMSDK::IZoomSDKRendererDelegate` and overrides three methods:

```cpp
class ZoomSDKShareRendererDelegate : public ZOOMSDK::IZoomSDKRendererDelegate {
public:
    virtual void onRawDataFrameReceived(ZOOMSDK::YUVRawDataI420* data) override;
    virtual void onRawDataStatusChanged(ZOOMSDK::RawDataStatus status) override;
    virtual void onRendererBeDestroyed() override;
};
```

Kwame's image handling belongs in `onRawDataFrameReceived`, which is called when a share frame arrives. `onRawDataStatusChanged` reports renderer status changes, and the example uses `onRendererBeDestroyed` to close its output file.